**Can't I detect batchable Claude API traffic automatically? I'd like to skip interviewing five teams about their jobs.**

The data will narrow the list for you, though the final answer has to come from people. Request the Claude usage data with a finer `time_bucket_width`, and scheduled spikes become visible, such as a burst that recurs at the same hour. Those spikes are the leads worth following up for batch processing. Usage data doesn't settle whether a given job's results can wait, and the batch ceiling (50% of standard-tier spend that nobody is waiting on) depends on exactly that. Bring the spikes you found to the teams that own the application and ask which of that traffic can tolerate a delay.